Priya runs IT for a logistics firm, and she already controls the company's desktop AI app from one admin screen. Her developers want the coding tool and her finance team wants the assistant inside spreadsheets and email. She wonders whether she needs separate places to manage each.

Anthropic's changelog entry of November 20, 2026 answers this. It announced that the Enterprise Admin Console added Claude Code and Claude for Excel, PowerPoint, Word, and Outlook. Admins who manage Claude Desktop from the Enterprise Admin Console can now manage these products there too. The addition is marked as a beta, and it is for organizations that Anthropic has set up on the console. If Priya's firm is one of them, she can handle Claude Desktop, Claude Code and the four Microsoft 365 add-ins from the same console.